Many families in India cannot find out what is happening in their own court cases. Most court portals are hard to navigate, put several CAPTCHAs in the way and present content overwhelmingly in English, which effectively shuts out low-income people and those who do not speak English. This is the information access crisis for litigants that Anthropic sets out in its case study on Adalat AI, the legal-tech nonprofit.